**How large an image can stay when Claude processes it**

An image sent to the Claude API keeps its proportions when Claude resizes it, and it ends up as big as two ceilings jointly permit. If no side may pass 1,568 px and the cost may not pass 1,568 visual tokens, the model is on the standard resolution tier. Ceilings of 2,576 px and 4,784 visual tokens belong to the high-resolution tier. Meeting only one ceiling is not enough: the final size must respect the edge limit and the visual token limit together.